**A testing helper that sits idle**

Marcus builds mobile apps and wrote a helper for fixing failing tests. It works well when he asks for it by name, but it seldom gets picked otherwise, and he is tired of repeating the reminder.

His helper is a Claude Code subagent, a specialized assistant that handles one type of task in its own context window. In Claude Code, Claude delegates to subagents automatically and weighs three things: the task description in the request, the `description` field in each subagent's configuration, and the current context. The `description` field is the part that Marcus sets once, and a phrase like "use proactively" there encourages proactive delegation:

```yaml
---
name: test-runner
description: Fix failing tests. Use proactively after code changes.
---
```

Describing the task clearly in his requests matters too, because Claude also considers that wording when it decides whether to delegate.